Sending a demand letter may start the clock on disputes, counterclaims and statutes. It may also count as an attorney communication, and it may carry implications under FRE 408 or a state equivalent. A reviewer sees these three warnings in the closing note on the draft, before anything goes out. That note is the send gate, appended by `/demand-draft`, a skill in the litigation-legal plugin of Anthropic's claude-for-legal repository.